Reviewing a Claude Cowork draft, such as an offer email, is easier when you know which parts to check first, and the draft fits better when it follows your own structure and voice. The first comes from a prompt line, "flag anything you're not confident about." The second comes from placing a sample you like in the folder Claude works from. These are the practices of flagging uncertainty and supplying an example to match.